# Data model: tracking pending calls that may never need your answer

An application that answers calls for a Claude Managed Agents (beta) session with async tools usually stores a row for each call that waits on it. Scripts make those calls, and the server can finish one before the application does. The row therefore needs three states.

**`waiting`.** The call needs your confirmation or your custom tool result.

**`closing`.** You updated the agent's tools on the primary thread and removed this call's tool. The server will close the call, but the close can wait until the thread next runs, such as after your next `user.message`. A confirmation sent during this gap doesn't allow the call.

**`closed`.** The server wrote a result with `is_error` set to `true`. For one of the agent's custom tools, that result is a `user.custom_tool_result` event. A row can jump straight here from `waiting` when the server ends the call's script, because ending a script closes even the calls that wait on you.

Three invariants keep the model honest:

1. A `closed` row doesn't imply a finished script. After a tool removal, the script receives the error and continues, so the session can go `running` without any event from you.
2. A late answer doesn't reopen a row. The answer has no effect on the closed call, even if you see the thread go `running` and then idle again.
3. A `closed` row doesn't prove that nothing ran. In a self-hosted sandbox, a worker can still execute the call, for instance when it next claims the session. Don't rely on the close to block an action in that environment.